**Format of the ip-legal practice profile**

The practice profile written by the cold-start-interview skill, in the ip-legal plugin of Anthropic's claude-for-legal repository, is prose with occasional tables. The skill lists writing YAML in this profile among the failure modes Claude should avoid. YAML has its place in a different file, the portfolio register of the user's IP registrations. Both files sit in `~/.claude/plugins/config/claude-for-legal/ip-legal/`: the profile as `CLAUDE.md` and the register as `portfolio.yaml`.